**The eval script runs cleanly, so why not start tuning right away?**

*Our eval for a Claude-powered support bot prints a score with no errors. A teammate says we still need checks before the first round. Isn't that just delay?*

Your teammate is right. In the `/claude-api hillclimb` workflow, where you run a fixed eval, read the failures, change the app and run again, a runnable eval is not yet a trustworthy one. A set of must-pass harness checks comes before round 1, covering detectable effect size, mechanism wiring, aggregation, grading, the served model and retries. Climbing on a broken measurement is worse than not climbing at all: you end up "improving" an artifact of the harness, you declare victory, and you ship nothing.